**Contents of the redacted tracker comment in launch-review**

The redacted tracker comment of the launch-review skill (product-legal plugin, Anthropic's claude-for-legal repository) is the short non-privileged block meant for a launch ticket. It contains only the launch status (green, yellow or red), the conditions as bulleted instructions to the PM or engineering, and a deadline and an owner per condition. The skill's example includes:

```markdown
**Launch status:** Blocked pending conditions below.

**Conditions:**
- [ ] Attach completed PIA to ticket — Owner: [PM] — Due: [date]
```

It carries no work-product or privilege header, risk rationale, internal legal discussion, regulatory citations or escalation notes.